An organization with several research preview MCP tunnels in Claude Enterprise might need to rotate the **Beta token** on each of them after a single incident. Every rotation disconnects the tunnel clients that use that token, and the Owner contacts the Anthropic account team as well. What sets off this wide response is a Tunnels API key that could have leaked. After the Owner has revoked the active keys, the rule is to regard each tunnel's Beta token as exposed too.